Priya leads a small platform team and is tired of jumping between her editor, a paging tool and a document folder every time production misbehaves. She wants one place to check a release before it ships, handle an outage while it is happening, manage who is on call, and review what went wrong afterwards.

The Claude plugin marketplace lists a plugin called Rootly, at claude.com/marketplace/plugins/rootly, that covers that whole span from the IDE. Its listing calls it "full-lifecycle incident management" and names four areas: deploy safety, incident response, on-call management and retrospectives. The listing's pitch is that teams can prevent incidents before deploy, respond in real time and learn from post-mortems, all powered by Rootly. Priya can install it with the page's "Add to Claude" button.